The Data Analyst plugin in Anthropic's anthropics/knowledge-work-plugins repository works best when connected to data infrastructure through MCP servers, which are configured in `.mcp.json` or Claude Code settings to enable direct data access. Its README suggests adding servers for:

- Data warehouse: Snowflake, Databricks, BigQuery, Definite or any SQL-compatible database
- Analytics/BI: Amplitude, Looker, Tableau or similar
- Notebooks: Jupyter, Hex or similar
- Spreadsheets: Google Sheets, Excel
- Data orchestration: Airflow, dbt, Dagster, Prefect
- Data ingestion: Fivetran, Airbyte, Stitch